An office manager at a small architecture studio doubles as its IT person. A partner asks him what the small background messages are that leave his computer while Claude's side panel is open in Office.

Some are the usage events of Claude for M365. The add-in sends them to Anthropic's server at `pivot.claude.ai`, which forwards them to Anthropic's event logging service. Each event has a name and properties such as counts, durations, the model, and the Office app with its platform and version. It also carries the device identifier and an ID for the task pane session.

The studio signs in with Claude accounts, so its events also carry the account and organization IDs. Before sending, the add-in removes fields known to carry file names, file paths, error text, and connector and tool names, though that filter works only on fields it names.